A team lead at a music school's software vendor hands a new hire her first project, browser video lessons, and she asks what to learn first.

The project uses the Zoom Video SDK for Web, a JavaScript library for custom video sessions. The video-sdk/web skill of the partner-built Zoom plugin (`anthropics/knowledge-work-plugins`) recommends this order for newcomers:

1. Read the architecture pattern in `concepts/sdk-architecture-pattern.md`, which the skill says lets a developer implement any feature.
2. Implement session join with `examples/session-join-pattern.md`, which has working join code and code for the JWT, the signature generated on the server.
3. Listen to events with `examples/event-handling.md`, a step marked critical because the SDK is event-driven.
4. Implement video with `examples/video-rendering.md`, using `attachVideo()` and not `renderVideo()`.
5. Troubleshoot with `troubleshooting/common-issues.md`, which has a quick diagnostic checklist and error code tables.

In this order, events come before video.